The ZDR notice to an end customer, meaning the moment you tell one of your own customers that zero data retention (ZDR) applies to their Claude requests, comes last. First, ZDR access must be on. You must also have recorded that the customer is eligible, marked them as eligible on their user profile, and moved their traffic to the workspace with ZDR. The mark is written once access is on and before the traffic moves.